**Q: To keep things simple, I planned to run everything through our EFS-enabled Google Cloud project and just omit the profile ID for internal jobs. That skips EFS for those calls, right?**

Omitting the ID gets those calls refused. On the models that Enterprise Frontier Safeguards (EFS, in beta) covers, your EFS project on Claude Models on Google Cloud (Google managed) refuses any request without an active user profile. A user profile is the per-customer record you name in the `anthropic-user-profile-id` header, and it is active when `programs.efs.status` is `active`.

On this platform, the Google Cloud project is what separates EFS traffic from other traffic. Send your internal jobs through other projects, and do the same for end customers who don't have EFS.